Each Monday, Jonas, an office manager at an architecture practice, has one question: is Anthropic still waiting to hear from us about anything? The full list he pulls mixes pending items with old ones, and he is tired of sorting them by eye.

The Claude platform's beta Compliance API lets him narrow the list of review cases by status. The filter type, `BetaComplianceReviewCaseStatusFilter`, accepts two values:

- `"open"`: cases that Anthropic is waiting for a response to.
- `"closed"`: cases that Anthropic has stopped waiting on.

The mixing happens because `GET /v1/compliance/review/cases` returns open and closed cases together unless `status` is set. Setting `status` to `"open"` leaves exactly what Jonas wants on a Monday. For a look at what Anthropic no longer awaits, he would choose `"closed"`.